**Where's the switch that enables multiple tool calls per turn in Claude Managed Agents? Can't find it anywhere.**

You have nothing to enable. In Managed Agents, parallel tool use, Claude's ability to call several tools in one response, is always on. That differs from the Messages API, where the feature is on by default and can be turned off with `disable_parallel_tool_use: true` inside `tool_choice`.

Note the release status before you plan around it. Parallel tool use through Managed Agents is in beta, for all models, on three platforms: the Claude API, Claude Platform on AWS, and Claude Models on Google Cloud (Anthropic managed). On those same platforms, the Messages API status is Available.